Each file in a custom Agent Skill upload to Claude Platform is identified by the name that the caller attaches to it. How the name is supplied depends on the client. Code written with one of the Claude SDKs passes it through the file name arguments, while a cURL command supplies it with the `;filename=` suffix.